**Directory layout of the Skills cookbook**

The `skills/` directory of anthropics/claude-cookbooks holds the Skills cookbook, whose three progressive Jupyter notebooks sit in `notebooks/`. Its CLAUDE.md marks the second and third notebooks as work in progress (WIP) and lays out the tree this way:

```
skills/
├── notebooks/              # 3 progressive Jupyter notebooks
│   ├── 01_skills_introduction.ipynb
│   ├── 02_skills_financial_applications.ipynb  # WIP
│   └── 03_skills_custom_development.ipynb      # WIP
├── sample_data/           # Financial datasets for examples
├── custom_skills/         # Custom skill development area
├── outputs/               # Generated files (xlsx, pptx, pdf)
├── file_utils.py          # Files API helper functions
└── docs/                  # Implementation tracking
```

Beside the notebooks are example data, a custom skill area, generated files, helper code and tracking documents.